**Token audience in MCP authorization**

The audience of an access token names the server that the token was issued for; in a JWT it is the `aud` claim. A Model Context Protocol (MCP) server must reject tokens that weren't issued for it. The `resource` value that the client sends during authorization, set to the MCP server's URL, should become the token's audience. Some authorization server products need a setting for this, or let you configure the audience on a scope instead.